Users of a subtitle-cleanup tool keep asking it to rename files, edit single lines and run shell commands, but the developer's old integration only ever lets Claude execute Python. His workaround is a long prompt explaining how to express each file chore as a Python script.

The limit comes from the version of the code execution tool that his Claude API requests name. The legacy type, `code_execution_20250522`, ran Python and nothing else. Starting with `code_execution_20250825`, the current versions give Claude Bash commands and file operations inside Anthropic's sandboxed container, which covers the shell work and the file editing directly. He swaps the tool entry for this one:

```json
{"type": "code_execution_20250825", "name": "code_execution"}
```

His existing Python runs keep working. Any code that reads the responses needs a review, though, since results now arrive as `bash_code_execution_result` and `text_editor_code_execution_*_result` instead of `code_execution_result`.